# Configuration review: a Google rollout for Claude Desktop on third-party inference

An administrator submitted a plan to connect BigQuery, Gmail, and Google Drive through Google's remote MCP servers, with Gmail attachment downloads and Drive uploads. The plan included this `managedMcpServers` entry for delivery through MDM:

```json
{
  "name": "BigQuery",
  "transport": "http",
  "url": "https://bigquery.googleapis.com/mcp",
  "oauth": {
    "clientId": "CLIENT_ID.apps.googleusercontent.com",
    "authorizationServer": ["https://accounts.google.com"]
  }
}
```

**Comment 1: the secret is absent.** With no client secret in the entry, users will finish the browser sign-in and then hit `client_secret is missing`. Add the secret of the OAuth client that `clientId` names, and keep the authorization server as it is:

```json
"oauth": {
  "clientId": "CLIENT_ID.apps.googleusercontent.com",
  "clientSecret": "GOCSPX-YOUR_CLIENT_SECRET",
  "authorizationServer": ["https://accounts.google.com"]
}
```

In the Enterprise Admin Console, these keys correspond to the **Client ID**, **Client secret**, and **Authorization server** fields.

**Comment 2: the firewall list is one Gmail host short.** For Gmail, the plan allows outbound HTTPS only to `gmailmcp.googleapis.com`, the Gmail MCP server's host. Claude Desktop reads attachments from `gmail.googleapis.com`, so devices need that host as well. Attachment downloads also require Claude Desktop 19.56994.0 or later.

**Comment 3: uploads aren't switched on.** Before Claude can upload to Google Drive or attach files to Gmail emails and drafts, set `mcpFileUploadsEnabled` to `true` and deploy Claude Desktop 20.10192.0 or later. Check your other managed servers before you approve this change, because the same setting lets Claude send files to them too.